**Decision guide: can I share or publish this skill in my Claude organization?**

On Claude Team and Enterprise plans, an individual has two ways to get a skill (a package of knowledge or workflow instructions for Claude) to other people. Sharing uses the "Share" button, and publishing to the organization uses the "Publish to org" button. Each has separate conditions.

**You want to share**

- *Has an owner enabled a sharing toggle?* The "Share" button stays hidden until an owner visits Organization settings > Skills and enables at least one of the sharing toggles. Two of them, Share with organization and Share with groups, are off unless someone turns them on.
- *Does your organization use custom roles?* If so, one more condition applies: the Share skills with groups capability has to be enabled on your role.
- *Still no option?* Ask your organization owner.

**You want to publish**

Publishing requires an owner to have turned publishing on, and it also depends on where the skill came from.

| Origin of the skill | Can you publish it? |
|---|---|
| You created it | Yes, if publishing is turned on |
| Someone shared it with you | No |
| It is one of Anthropic's built-in skills | No |
| You installed it from your organization's library | No |

For the three "No" rows, the obstacle is the origin of the skill, since a person can't publish those kinds of skills. For the first row, a missing button is a question for the organization owner.